Last term, Julian's group activity on negotiation fell apart. Forming teams took ten minutes, two groups finished early, and nobody knew how to report back. The business lecturer wants to plan the next one with AI help.

Lesson 4 of Claude Academy's AI Fluency for Educators course includes an Interactive In-Class Exercise option for this. Julian describes his classroom setup, typical class size, available time, the interactions that work with his students, and the learning goals. He then thinks through logistics such as how students form groups and share results, asks the AI to help anticipate different student responses, develops clear instructions and timing, and creates facilitation notes for himself. He also considers what happens if the activity runs too fast or too slow. The final check tests the instructions for clarity, considers accessibility and different learning styles, and plans for contingencies.